`customer-inquiry-intake` is the skill in the Claude for Manufacturing plugin that extracts an RFQ (request for quote) into an intake form, including the commercial terms as the customer stated them: payment, freight, packaging and liability. When a customer's terms conflict with the plant's standard terms, the skill tells Claude to flag the conflict. It specifically says not to accept such a term silently.